**What's this `container` object at the top of my Messages response, and should I store it?**

It describes the sandbox where the code execution tool ran Claude's commands. Whenever Claude runs code, the Claude API response gains a top-level `container` object holding the container's `id` and an `expires_at` timestamp.

Save the `id` if later requests should keep using the same container, and send it in the top-level `container` request parameter. With the Python SDK, where `first` is the earlier response:

```python
second = client.messages.create(
    model="claude-opus-5-6",
    max_tokens=4096,
    container=first.container.id,
    messages=[{"role": "user", "content": "List the files in /tmp"}],
    tools=[{"type": "code_execution_20250825", "name": "code_execution"}],
)
```

Without that parameter, each request runs in a new container. An expired container can't be reused: referencing it returns an error, and resending without `container` gets you a new one.